An imported vault credential shows up in generated Terraform configuration without its secret, and so does a deployment's GitHub repository. The Anthropic Terraform provider has no way to import secrets, so you supply them by hand in the write-only arguments of those resources, the ones with the `_wo` suffix. Imported skills also arrive incomplete: their files aren't importable, and each skill needs them added in its `file` blocks before you apply the import.